Fact-checking takes Ingrid longer than writing. She produces a museum newsletter, and after Claude summarizes background on an exhibit she searches the web for every date and name, with no idea where each statement originated.

Source grounding shortens that job. It means asking Claude to cite the source for each claim in its response. With those sources in hand, Ingrid can quickly check what holds up and see what requires additional research on her part.

The technique supports a habit described in Anthropic's 2026-09-10 report "How people check Claude's work," where 51% of the Claude Academy participants interviewed described verifying Claude's output against something external. To use it, Ingrid follows up in the same conversation, asking Claude to say where each factual claim came from, quote the passage, give a link or page number, and label general-knowledge claims "unsourced." She then compares the claims with the sources herself.